There is no sign-up to wait on before running Claude as an autonomous agent in a sandbox, whether Anthropic hosts that sandbox in the cloud or you host it yourself. What you do need to check is your organization's HIPAA readiness setting, because sandbox use of either type requires it to be off. These are the terms of the Claude Managed Agents beta, which you can use with both sandbox types without applying to join.